# Decision guide: fixing "There's an issue with the selected model"

```text
There's an issue with the selected model (claude-...). It may not exist or you may not have access to it. Run /model to pick a different model.
```

Claude Code shows this when the configured model name wasn't recognized or your account has no access to it. The hint at the end varies by surface, and so does the fix.

**Where are you running it?**

| Surface | Hint in the error | Action |
| :- | :- | :- |
| Interactive CLI | `Run /model to pick a different model.` | Run `/model` and choose among the models available to your account. |
| Non-interactive mode (`-p`) | `Run --model` | Pass `--model` with a valid alias or ID, or set `ANTHROPIC_MODEL`. |
| Agent SDK, TypeScript | None | Set `model` on `Options`. |
| Agent SDK, Python | None | Set `ClaudeAgentOptions(model=...)`. |

The Agent SDK has no hint because code sets the model. In either language, handle the structured `model_not_found` error and offer your own retry or model picker.

**Which provider serves the model?** On the Anthropic API, prefer an alias such as `sonnet` or `opus` to a full versioned ID. An alias is a short name that resolves to a default model, and that default can change over time. On a third-party provider, pin a current model version.

**Does the wrong model return after you change it?** In the CLI, that points to a stale ID stored somewhere. A model can be set in several places that have a priority order. Check them in that order and delete the stale value.